**Q: How do I get Claude to bulk-delete Cloud Storage objects in Claude Tag without the credential block refusing the POST?**

With **Block requests that mint new credentials** on for a Google Cloud identity in Claude Tag's federated agent access, a `POST` whose whole path is `/`, `/upload`, `/download`, or `/resumable` is refused on any Google API host other than `BUCKET_NAME.storage.googleapis.com` (current behavior, may change).

Through a regional endpoint, put the bucket name in the path:

```
POST https://storage.us-central1.rep.googleapis.com/BUCKET_NAME?delete
```

For a bucket named `upload`, `download`, or `resumable`, use the bucket's own host:

```
POST https://upload.storage.googleapis.com/?delete
```

In both cases, make sure that the connection's **Allowed hosts** cover the host you use.